An operations engineer, Amara, keeps an inventory of the data files that her platform depends on, with a size and a hash for each. One row is still blank: the file of qualifying organizations that Anthropic maintains.

She can fill it from the Claude API's Get Eligibility List endpoint, `GET /v1/user_profiles/eligibility_lists/{eligibility_list_id}`, which is in beta and callable only by platforms that Anthropic has approved for this. Each eligibility list version is one file of the organizations that meet an Anthropic policy's definition. In the example response, the `file` field is an object describing that file:

```json
"file": {
  "sha256": "9f86d081884c7d659a2feaa0c55ad015a3bf4f1b2b0b822cd15d6c15b0f00a08",
  "size_bytes": 5641440
}
```

`sha256` is the file's hash and `size_bytes` is its size in bytes. Amara copies both values into her inventory beside the version's `elst_...` ID. A version never changes, so the row stays tied to that one file.